The `modernize-verify` command of the code-modernization plugin for Claude Code sets limits on what Claude may touch. Claude writes nothing in `legacy/`, the folder holding the old code. It never hand-edits the built code, the tests, an output or a result to improve a verdict, and it never ticks or approves anything a person owns. Before running any suite or the legacy code, Claude reads the configuration for the databases and services it connects to; if any is not a local or throwaway instance, it stops and asks which environment to use.